**"Choosing the right model"**

"Choosing the right model" is Anthropic's Claude Platform guide to model selection, and it explains how to weigh three factors: capabilities, speed, and cost. Current models differ on these. Claude Opus 5.6 has moderate comparative latency and a base price of $4 per million input tokens and $20 per million output tokens, while Claude Sonnet 5.6 is rated fast and costs $2 and $10 respectively.